An alumni directory asks Claude to extract a graduate's details from a reunion questionnaire as structured data. After the developer streams the request and collects the message, the line meant to produce a typed object returns nothing, although the response text clearly contains the JSON.

This is how the Anthropic PHP SDK behaves. A message assembled by `MessageAccumulator`, the class that builds a final message from stream events, does not get its structured output parsed automatically. On such a message, `parsedOutput()` is `null`.

The data is still in the text block. For a `StructuredOutputModel` class, here named `Person`, the developer decodes that block and builds the object directly, with `$block` as the text block:

```php
$person = Person::fromArray(json_decode($block->text, true));
```